**I've been having Claude edit a plugin under `~/.claude/plugins`, and that plugin has its own `.claude/skills` folder. After updating Claude Code, those skills stopped showing up while Claude works in there. Did I break something?**

Probably not, since this matches a change in Claude Code 2.1.321 to nested skill loading. As of that release, `.claude/skills` folders located inside `~/.claude/plugins` no longer load when Claude works on files there. The changelog lists it as a change in behavior, and it names that one location: skill folders nested inside `~/.claude/plugins`.